**The daily comparison: inputs, output, and when to skip it**

The daily Security posture comparison takes two inputs: the attestation activities kept in your security information and event management (SIEM) store, and the current results returned by the Compliance API's Security posture endpoint. Run once a day, it reveals what the SIEM store is missing and sorts out which mismatches call for a person. An integration whose only job is reporting current results can leave it out.